# True or false: five claims about upgrading self-hosted Claude Managed Agents to 0.20.0

**1. "A client that sends a memory store's `access` as a number gets an error if the meaning changed."**
False. Releases after 0.16.0 swapped the meanings of those numbers, and the client receives the other permission silently. Sending `read_only` or `read_write` avoids the problem.

**2. "A coordinator can write a skill's version as `latest` while its subagents write the newest number."**
False. Releases after 0.17.0 began refusing to start sessions when one skill's version is written differently, and `latest` counts as different. Use a single value and point the coordinator to the updated subagents.

**3. "Leaving the sample server API key in place stops the server."**
True for upgrades from 0.17.0 or earlier. The key `<pick-a-strong-server-api-key>` is publicly known and must be replaced. Release 0.20.0 also doesn't start with an `http://` `issuer_url` or secret manager address, including variables such as `AWS_ENDPOINT_URL`, so these move to HTTPS. It also doesn't start with `admin` given to everyone through `default_role` or a group pattern such as `*`. Only named groups should hold `admin`, and callers with a lower role see only what they created.

**4. "NodeLocal DNSCache can keep sandboxes from starting."**
True on Kubernetes from 0.16.0 or earlier with `egress.mode` set to `closed` or `gateway`. Sandboxes don't start if they can reach node-level DNS or reach the internet over IPv6. Run the startup checks and close any open route.

**5. "`egress.gateway.internalCIDRs` can be copied over unchanged."**
False if it has IPv6 entries. On Kubernetes from 0.17.0 or earlier, the chart refuses those, so delete them. Also check that the egress gateway reaches the Kubernetes API, DNS, and the server without that list.